**Does Claude grind through a long reasoning pass even for trivial questions?**

Not with adaptive thinking. That is the Claude Platform mode in which the amount of reasoning Claude does before answering scales to the request. A question with a one-fact answer gets little thinking or none, while a tricky bug gets lengthy thinking.

In the Messages API you ask for it through the `thinking` parameter:

```json
{"thinking": {"type": "adaptive"}}
```

With this setting, a mix of easy and hard requests doesn't get a uniform amount of reasoning. Claude determines how much each one needs, so a quick lookup and a difficult debugging session are treated differently.